The `clearance` skill in the `ip-legal` plugin of Anthropic's anthropics/claude-for-legal repository reads the practice profile before it runs a trademark triage. The profile is this file:

```
~/.claude/plugins/config/claude-for-legal/ip-legal/CLAUDE.md
```

Four things are pulled from it: the user's role (lawyer or non-lawyer, which changes the work-product header and the non-lawyer gate), the "registered in" and "enforce where" jurisdictions that serve as defaults if the user doesn't specify any, the available integrations, and the decision posture on subjective legal calls.